An organization with a set of older static forms, which have no fields to click or type into, can reuse them as fillable documents. Adding interactive elements across those forms can be done as batch edits. The way to do it is to upload the existing forms to Claude and ask it to turn them into interactive PDFs that recipients complete in their PDF reader.